Every ShipBob merchant has an included way to bring fulfillment data such as orders, inventory and shipments into Claude. The company responsible for it is ShipBob, which both built the integration and maintains it. Merchants looking for it in the Claude marketplace will find it as the ShipBob connector, which works across the channels and fulfillment centers on their account.